# Checklist: point a Claude Code self-hosted runner at Amazon Bedrock

Use this checklist when the runners of a Claude Code self-hosted environment (public beta, Team and Enterprise plans) should send their sessions' model requests to Amazon Bedrock in your AWS account. A runner is the process you deploy to execute cloud sessions.

- [ ] **Use case details are submitted** for Amazon Bedrock.
- [ ] **The IAM policy is narrow.** It limits `bedrock:InvokeModel` and `bedrock:InvokeModelWithResponseStream` to the inference profiles your sessions use and to the foundation models behind those profiles. Attach it to an identity that can do nothing else.
- [ ] **Egress rules allow the Bedrock endpoints.** Without that access, Claude Code can go on retrying for hours before an error appears in the session.
- [ ] **The variables are in the runner's environment**, for example in the container spec or service unit, or on the workload your `spawn-runner` hook starts if runners are on demand. Set only one provider's variables, substitute your own region, and restart the runner.

```bash
export CLAUDE_CODE_USE_BEDROCK=1
export AWS_REGION=us-east-1
```

- [ ] **Repository settings are confined.** Run first in the default `warn` mode of `--confine-repo-settings` and clear whatever it logs. Then start the runner with `--confine-repo-settings enforce`, which turns away sessions on repositories whose committed settings it flags.
- [ ] **A session sees the variable.** Your shell on the host is a separate process and proves nothing. Start a session in the environment and ask Claude to run:

```bash
env | grep -E 'CLAUDE_CODE_USE_(BEDROCK|VERTEX)'
```

A line setting `CLAUDE_CODE_USE_BEDROCK` to `1` confirms delivery, and empty output means no provider variable arrived. If the `CLAUDE_CODE_USE_VERTEX` line shows up beside it, Claude Code uses Amazon Bedrock. The command reveals configuration only, so confirm actual requests in your AWS account's metrics or request logs.